Accenture, writing in Anthropic's 2026 State of AI Agents report, gave two reasons why standalone language models struggle with complex tasks: they lack external context, and they can't take action independently. The firm said that pairing the models with conversational interfaces, which let users interact with AI through natural dialogue, unlocks capabilities such as coding through dialogue.